Only the first 100 characters of a violation attribution key are compared in the Anthropic Sandbox Runtime, and the default key is the wrapped command string. Two long commands that begin alike would therefore share violations, and repeating the same text would pick up events from the previous run. The README's recommended fix is an opaque id per invocation (a tool-use id, for instance) passed as `commandId`. Lookups through `getViolationsForCommand` or `annotateStderrWithSandboxFailures` must use that identical, non-empty string; an empty one is treated as absent, and the key reverts to the command.

```typescript
const wrapped = await SandboxManager.wrapWithSandbox(
  assembledCommand,
  undefined,
  undefined,
  undefined,
  { commandId: invocationId, commandText: rawCommand },
)
const annotated = SandboxManager.annotateStderrWithSandboxFailures(
  invocationId,
  stderr,
)
```